A bike-rental app gives its agent a function for reserving a bike, implemented in the app's own backend. The dashboard marks reservations as done when the event shows permission granted, but riders arrive to find nothing booked.

In Claude Managed Agents such a function is a custom tool, one that your application runs. The agent emits an `agent.custom_tool_use` event, and on that event `evaluated_permission: "allow"` means the call is yours to run. It does not mean the call already ran. This differs from a prebuilt tool's `agent.tool_use` event in a cloud environment, where Anthropic executes the allowed call.

The backend should read `evaluated_permission` on the event, run the reservation code if the call is allowed, and send back a `user.custom_tool_result` event with the result. The dashboard should mark a booking complete only after that code finishes. The field is absent on some `agent.custom_tool_use` events, so check for it first.